`.withResponse()` resolves to an object that destructures neatly into the parsed message and the raw HTTP response. In the Anthropic TypeScript SDK, its `data` property is the parsed result and its `response` property is the `Response` from `fetch()`. Renaming them during destructuring keeps the later code readable:

```typescript
const client = new Anthropic();

const { data: message, response: raw } = await client.messages
  .create({
    max_tokens: 1024,
    messages: [{ role: "user", content: "Hello, Claude" }],
    model: "claude-opus-5-6"
  })
  .withResponse();
console.log(raw.headers.get("X-My-Header"));
console.log(message.content);
```

Here `raw` supplies the header value and `message` supplies the content, both from a single request.